Hundreds of unrelated secrets sit in the secret managers of a solar-panel monitoring company, and its new fault-triage agents should touch none of them. The company runs one self-hosted Claude Managed Agents server on AWS and plans a second on Azure.

Each server should reach its secret manager through one identity, confined to the name prefix reserved for that server in its `secret_store` settings. The release archive's `iam/` directory has a file for each secret manager: `aws-secrets-manager-policy.json`, `gcp-secret-manager-role.yaml`, `azure-key-vault-role.json`, and `hashicorp-vault-policy.hcl`.

The Azure plan needs one adjustment. An Azure role covers a whole key vault, not a prefix, so a role on a shared vault would extend to the other secrets there. With Azure Key Vault, give the deployment a key vault of its own, one that uses Azure role-based access control.